**Q: My agent reads uploaded files and retrieved content. How do I stop hidden text in them from steering it?**

Anthropic's guide "Zero Trust for AI Agents" recommends input isolation as a defense against prompt injection. Input isolation treats all natural-language inputs as untrusted. Text that a user provides, documents that get uploaded and content that the agent retrieves all pass through validation before they can influence the agent's behavior.

Your case is indirect injection, meaning an attack that arrives through external data sources instead of direct user input. For that kind of attack, the guide cites Microsoft's Spotlighting technique, which clearly delimits untrusted content. According to the guide, Spotlighting reduces the success rate of indirect injection attacks from over 50% to under 2%.